Adding `"WebFetch"` to `permissions.deny` in Claude Code leaves a gap, because a tool-level deny doesn't keep a shell command off the network. Closing that gap takes a layer in which Claude's shell commands lack a direct path outward and every connection gets compared with a list of domains. That layer is the Claude Code sandbox, configured under the `sandbox` key, and the list is `sandbox.network.allowedDomains`. An engineer can still approve an unlisted host unless the administrator's managed settings also turn on `sandbox.network.allowManagedDomainsOnly`.